Picking a beta header for Claude's MCP connector that is listed on all four supported platforms leaves two candidates. The connector reaches remote Model Context Protocol (MCP) servers from the Messages API, and `mcp-client-2025-11-20` and `mcp-client-2026-11-21` are each listed for Microsoft Foundry, Claude Platform on AWS, the Claude API and Claude Models on Google Cloud (Anthropic managed). At the other extreme is a deprecated header that none of the four lists among its required headers: `mcp-client-2025-04-04`.